A configuration file that maps each deployment target to a model string needs just two special cases for Claude Sonnet 5, and both involve Bedrock. For Amazon Bedrock (bedrock-runtime), the entry is `global.anthropic.claude-sonnet-5`. For Amazon Bedrock, the entry drops `global.` and reads `anthropic.claude-sonnet-5`. Any other platform that carries the model, the Claude API and Claude Platform on AWS among them, can fall through to the unprefixed `claude-sonnet-5`.